A storm knocks out the marina office's internet while its berth-assignment agent is waiting on several lookups. Back online an hour later, the software must decide which ones still deserve a reply.

For a paused Claude Managed Agents (beta) session, start from the latest `session.status_idle` event, the one saying the agent has stopped for input. Its `stop_reason.event_ids` lists the tool calls to answer. The Python SDK returns past events through `client.beta.sessions.events.list(session.id)`.

Some listed calls should be left alone. Skip a call if its session thread has terminated. Skip it as well if the thread already shows an `agent.tool_result` or `user.custom_tool_result` for it that you didn't send.

One exception applies to sessions with async tools, where the agent can continue while calls wait. There the idle event's list can be incomplete, so also answer calls in the history that still await you.